# Five upkeep commands in the single-agent-loop-kit, compared

The upkeep step of Anthropic's single-agent-loop-kit (`skill/steps/05-upkeep.md`) maintains one agent that has absorbed former subagents as skills and tools loaded on demand. It names five commands, each with a different job.

| Command | What it works on | What it does |
|---|---|---|
| `/claude-api prompt-audit` | System prompt, skills, tool descriptions | Flags instructions written for older models and proposes a diff |
| `/skill-doctor` | The skill library | Shows each skill's cost in context and how often it is used |
| `/skill-creator` | New and existing skills | Drafts new skills and audits existing ones for vague or overlapping descriptions |
| `/claude-api hillclimb` | A skill or tool description | Iterates on it against the eval |
| `/claude-api cost-optimize` | Token spending | Profiles where tokens go and proposes savings one change at a time |

The two library commands answer different questions. `/skill-doctor` reports cost and usage, and the kit says to remove the skills it shows nobody loading. `/skill-creator` looks at wording instead, finding descriptions that are vague or that overlap with one another.

Both `prompt-audit` and `hillclimb` can touch a skill or a tool description, but they look for different things. The audit searches for instructions written for older models, and individual teams may run it on their own skills. Hillclimb works against the eval, the scored test on which the kit compares changes, and should receive one target at a time.

Timing separates `cost-optimize` from the rest. The kit lists it under the heading "Tune, then trim cost" and says to run it once the design has stopped moving, which places it after tuning.